**Contract search results limited to each user's access**

When a person searches Ironclad contracts through Claude, the results are restricted to that person's permissions, and this scoping happens automatically. The feature is built as an extension of the contract search that Ironclad already has. Less time spent searching and more time spent acting on the findings is the benefit Ironclad claims for teams. This search belongs to Ironclad's MCP (Model Context Protocol) server, found in the Claude marketplace as Ironclad Contracts.